SEP-3398, the Model Context Protocol (MCP) release cycle proposal accepted on 2026-10-14, has a fixed rule for proposals that are not finished in time. An unfinished proposal moves to a later release cycle, and the release date stays where it is. A March or September specification release is not postponed to wait for a SEP, the term for an MCP proposal, that is still incomplete.